"Were you asked about your end users?" is the thing to recall if your Claude Platform application still has no approved user profile for Enterprise Frontier Safeguards (EFS). One route to a whole-application profile applies if you were asked, and a different route applies if you weren't. The asking is done by the Claude Console, which might raise the question while you are creating a workspace with EFS on or turning on EFS for one.